**Where does an agent's level of effort get written?**

Agents in Claude Managed Agents can be configured at one of five named levels, which are `low`, `medium`, `high`, `xhigh` and `max`. The level is stored with the model choice, so an agent that names its model as a plain string must switch to the object form before a level can be added:

```json
{"id": "claude-opus-5-6", "effort": "high"}
```

This object is the value of the agent's `model` field, and the key carrying the level is `effort`.